Only the five schedulers at a film production company need Claude to book meetings; the rest of the crew just reads calendars. Amara, who holds at least the required Cloud Application Administrator role in Microsoft Entra, can arrange this for the remote Microsoft 365 connector in Claude Desktop on 3P, because Entra can record consent for a single user.

She keeps the read scopes approved for the tenant and revokes every write scope tenant-wide. For each scheduler, she follows Microsoft's "Grant consent on behalf of a single user" procedure with these values:

- Client application: `07c030f6-5743-41b7-ba00-0a6e85f37c17`
- Resource: Microsoft Graph
- Permissions: the write scopes the user needs, here `Calendars.ReadWrite`

Where a scheduler already has a grant on the **User consent** tab of the **M365 MCP Server for Claude** app, Amara updates that grant. Microsoft's script creates a new grant and assumes none exists.